"Start messy" is the first tip in the `/process-doc` skill of Anthropic's Operations plugin, a skill that documents a business process as a standard operating procedure (SOP). The tip says that users don't need a perfect description. They can tell Claude how the process works today, and the skill has Claude give that account its structure.